Anthropic's guide "The AI investment firm" says that most systems of record were built for a person looking at a screen. According to the guide, data teams now make a range of firm data available to agents as tools: tick stores, the security master, positions, the deal pipeline, portfolio-company metrics, and data warehouses. Access to these tools is set by team and business unit.